Strong technical effects can leave a MultiVI result for paired RNA and ATAC data dominated by batch. The fix is to make sure `batch_key`, which names the batch column, has been set; it is passed when the MuData object is registered through `scvi.model.MULTIVI.setup_mudata`, for example as `batch_key="batch"`. This cause and remedy appear under "Batch dominates" in the troubleshooting table of the scvi-tools skill's MultiVI reference, which ships with the bio-research plugin.